A junior developer at an events agency can't get her embedded Zoom meeting to connect. A senior colleague offers to look, and she wonders what to paste into the chat and what to keep back.

The inputs step of the Meeting SDK triage intake answers that. The intake belongs to the Zoom plugin, a partner-built Claude plugin in the anthropics/knowledge-work-plugins repository, and it asks for exact values and formats, copied and pasted, with secrets redacted. The values include:

- `meetingNumber`, which is digits only
- `passcode` / `password`
- `userName`
- `sdkKey`, which the intake marks as OK to share

She copies these from her Zoom Meeting SDK code as they are rather than describing them from memory, so that her colleague sees the formats too. She leaves `sdkKey` visible and redacts any secrets before sending.